**My understanding is that claude-for-legal's worker-classification skill only does the analysis, and the contract itself has to come from somewhere else. Correct?**

Correct. The `worker-classification` skill in the employment-legal plugin of Anthropic's claude-for-legal repository does not draft the contractor agreement, and it does not draft the statement of work (SOW) for a vendor engagement. What it produces is a classification analysis of a proposed arrangement. Where independent-contractor status looks viable, its next steps tell the user to ensure that the written agreement reflects the terms supporting that status under the researched test, but writing that agreement is outside the skill.